A data engineer comes back to her laptop and finds that messages from her phone stopped reaching the Claude Code session that was fixing her pipeline scripts. She wants to know what broke before trying anything.

Her interactive session uses Remote Control, which links a local Claude Code session to claude.ai/code and the Claude app. When that connection fails, the `/rc` indicator changes to show the failure. Claude Code also gives the reason in a notification and adds it to the conversation, so she can read it there.

The usual fix is to reconnect:

```text
/remote-control
```

The exception is a reason saying the session changed somewhere else, such as another device taking it over; then she reconnects only if she wants it back. If the command opens a dialog reading `Remote Control isn't connected.`, she follows the step it gives, such as running `/login` or selecting **Continue** and trying again.